When a pipeline posts a Claude Desktop configuration that the server won't accept, no part of that document is saved. The Admin API reports the refusal with HTTP status `400` from `https://api.anthropic.com/v1/organizations/desktop_config`, the endpoint that exposes the Enterprise Admin Console configuration as JSON. There is no partial save to clean up afterward. Correct the document and send the whole thing again, since each write replaces the entire configuration.